**Decision Guide: Choosing a Skill in Google Analytics Skills – Automations.app**

Four of the skills in the Google Analytics Skills – Automations.app plugin for Claude handle planning, auditing and checking work in GA4 (Google Analytics 4). The right one depends on the question at hand.

*Do the BigQuery export numbers need to be compared with another GA4 view?* Choose `ga4-bigquery-reconciliation`. It first plans aggregate queries against the GA4 BigQuery export, then reconciles the export's metrics with either the GA4 interface or the Data API. The comparison is read-only, so this is the wrong tool for changing the export configuration.

*Are campaign links tagged inconsistently?* Choose `ga4-campaign-tagging-audit`, which audits the URLs already in use and drafts a consistent UTM scheme for GA4 acquisition reporting. Its job is attribution hygiene, and it is not intended to change active links automatically.

*Is a report going to be pulled through the Google Analytics Data API?* The skill for that is `ga4-data-api-report-planning`. It drafts read-only report requests and validates four things: the compatibility of dimensions and metrics, aggregation, pagination and quota. It suits both API query specs and QA (quality assurance) of responses.

*Has an event count moved, or is a measurement specification needed?* Use `ga4-events-and-key-events`. Its audit covers event counts, taxonomy, parameter availability and trends in key events, and it serves to diagnose count changes or draft measurement specifications without changing settings.